A staff engineer doubts that an automated assistant can admit a mistake or know when to leave an alert alone. She asks for concrete cases.

Anthropic's case study on Carvana lists several from the wholesale platform team's two-week test of Claude Tag in its Slack intake and alert channels. Claude Tag investigated an intermittent reporting gap and determined that it originated in a downstream service rather than the system initially suspected. It scoped a feature request down to a precise set of changes and caught a design trap the requester had missed. Triaging a build failure, it walked back its own first conclusion when a retry proved it wrong. Told that an infrastructure outage was the likely cause of one alert, it stood down, checked that nothing bad had slipped through, and flagged the follow-up for once the outage cleared.